A corporate development manager is sizing up a packaging company her employer might buy. She wonders how many similar listed businesses to compare it with and which numbers to collect. The DCF (discounted cash flow) command in the financial-analysis plugin of Anthropic's anthropics/financial-services repository answers this in its comparable company step. It tells Claude to use `skill: "comps-analysis"` for four tasks:

1. Identify 4-6 comparable public companies.
2. Pull operating metrics: revenue, EBITDA (earnings before interest, taxes, depreciation and amortization), margins and growth.
3. Pull valuation multiples: EV/Revenue, EV/EBITDA and P/E, where EV is enterprise value and P/E is price to earnings.
4. Calculate a statistical summary with the median and the 25th/75th percentiles.

These statistics feed the later DCF, where the medians act as benchmarks and the EV/EBITDA percentile band sets the sensitivity range.